Before she records anything, Hana, a language tutor advertising her lessons, asks where the voice for her multi-part video is supposed to come from. She has no sample to start with.

In the voice-continuity workflow of the QuickDesign skill, the first clip creates the voice. Segment 1 is a standard generation with Seedance 2.0 R2V (reference-to-video) using native audio, meaning the model produces the sound along with the picture. Hana's script goes into the prompt as quoted speech, in the form `The person says: "..."`, and the QuickDesign CLI's `--generate-audio` option stays on, which is its default. The voice that comes out of this segment establishes "the voice" for the rest of the video: its audio is later extracted and passed to segments 2 through N with `--reference-audio`.